**A run that is paused from the moment it starts**

Suppose an agent in Claude Managed Agents, a beta feature, starts a workflow run after its session has already hit the budget. The run, which is the server's background execution of a program that the agent wrote to coordinate other agents, begins paused. That paused state is called idle. Had the budget not been reached, the run would have begun as running. Together with ended, these make up the three states that a workflow run moves through.